**Q: I've heard `/claim-chart` always writes two CSVs per chart, one of them just for quotes and cites. True?**

True. The `/claim-chart` skill in the Litigation Counsel plugin of Anthropic's claude-for-legal repository marks CSV output as "always" and calls for a pair of files for each chart, in patent mode and in civil mode alike:

```
[chart-slug].csv
[chart-slug]_sources.csv
```

The first file holds the chart's values. The second is its companion and holds the verbatim quotes, the pin cites (citations to an exact page, paragraph or line) and notes. In both names, `[chart-slug]` is a placeholder for the chart's own short name, so the two files share a stem and differ by the `_sources` suffix.